Hana runs social media for a small sneaker label. She has a creator's phone selfie, a little soft and warm in color, and wants a shoe to appear in the woman's hand while everything else stays as it was shot.

The QuickDesign skill (quickdesign plugin, anthropics/claude-plugins-community) recommends what its avatar reference calls an edit-style prompt. Its example, in which `@Image1` is the uploaded selfie, matches Hana's need:

```
Edit @Image1: add a sneaker held in her right hand. Keep everything else identical.
```

According to that reference, this phrasing nudges the image model `nano-banana-2` toward modifying the photo's existing pixels in place and changing only the requested region. The lighting, grain, color cast, slight blur and "phone selfie" quality carry through. The described outcome is an image that looks as if the user had edited their own photo.